**Turning a Python agent's result into a Pydantic instance**

Working with an agent's answer as a typed object, rather than as raw data, starts with finding the right message among those that `query()` yields in the Python Claude Agent SDK. That message is an instance of `ResultMessage`, isn't flagged by `is_error`, and has a value in `structured_output`, the field holding schema-validated data. Once all three tests pass, the Pydantic class that defined the schema builds the typed object through its `model_validate` method.

```python
import asyncio
from pydantic import BaseModel
from claude_agent_sdk import query, ClaudeAgentOptions, ResultMessage


class FeaturePlan(BaseModel):
    feature_name: str
    risks: list[str]


async def main():
    try:
        async for message in query(
            prompt="Plan dark mode for a React app and list the risks.",
            options=ClaudeAgentOptions(
                output_format={
                    "type": "json_schema",
                    "schema": FeaturePlan.model_json_schema(),
                }
            ),
        ):
            if (
                isinstance(message, ResultMessage)
                and not message.is_error
                and message.structured_output
            ):
                plan = FeaturePlan.model_validate(message.structured_output)
                print(f"Feature: {plan.feature_name}")
    except Exception as error:
        print(f"Session ended with an error: {error}")


asyncio.run(main())
```